Anthropic SDK middleware, the hook that runs your code around the SDK's HTTP requests and responses, has a limited view of Managed Agents. It runs on the calls your SDK client makes to the Managed Agents API. It does not see the model calls that the agent makes inside its loop. Middleware support for Managed Agents is in beta on the Claude API, Claude Platform on AWS, and Claude Models on Google Cloud (Anthropic managed).